**Where does a new MCP tunnel install's name go on Argo CD and Docker Compose?**

*We already have a Claude Enterprise MCP tunnel stack called `mcp-tunnel`. For an extra install I know to pick something like `mcp-tunnel-3`, but where do I apply it if I'm not running Helm commands?*

On Argo CD, give the new name to both the Application and its namespace.

With Docker Compose, the name goes on the deployment directory, meaning the folder that holds `docker-compose.yaml`. Compose names a project after its directory, so a folder called `mcp-tunnel-3` is what gives the new install its own project name. In either tool, avoid reusing `mcp-tunnel`, since that can replace the running stack.